To package a repeated procedure so that Claude Code picks it up at the right moment, three pieces are needed: a name, a description that acts as the trigger, and the steps to carry out. All three are written in one file called `SKILL.md`. The folder that contains this file is what Claude Code calls a skill.